**Finding where Claude Code's start got stuck in VS Code**

To learn how much of its startup Claude Code finished before timing out, open the VS Code extension's logs. The entries near the line containing `Subprocess initialization` are the ones to attach to a bug report on the anthropics/claude-code GitHub issue tracker. Two controls open the logs: the Command Palette entry **Claude Code: Show Logs**, and the link beneath the conversation's error, which reads **Show logs** from extension v2.1.334 on and **View output logs** in earlier versions.